Amateur astronomers book time on a remote telescope through a chat assistant. Its custom pointing tool takes sky coordinates in a particular notation, and the developer wishes to show Claude a few well-formed calls instead of explaining the notation in yet more prose.

The Claude API has a tool property for this, `input_examples`. It holds example input objects that demonstrate how the tool is called, so the developer adds two or three valid pointing requests to the tool's definition.

The property works on user-defined tools and on Anthropic-schema client tools, where Anthropic defines the schema and the application runs the call. It is unavailable on server tools such as web search, on the wait tool (`wait_20261101`), and on the toolsets `computer_toolset_20260801` and `browser_toolset_20260801`. If the assistant also browses weather sites with the browser toolset, that entry gets no examples.